The legacy Cost API (`/v1/organizations/cost_report`, supported for Claude Console organizations) expresses every cost in USD, written as a decimal string in the lowest unit of the currency. That unit is the cent. An amount of `"2500"` therefore stands for 2,500 cents, which is $25, and not for $2,500. Code that consumes the report parses the string as a number and divides by 100 before showing dollars.